**One of our contractors uses a personal Claude Pro login, sometimes in the desktop app and sometimes in Claude Code. Our company has Legacy ZDR. Is that work included?**

None of it is. Legacy zero data retention (Legacy ZDR) excludes the Claude consumer products, which are the Free, Pro, Max, and Ultra plans. The exclusion follows the plan across surfaces: Claude's web, desktop, and mobile apps are all outside the arrangement for these customers, and so is Claude Code. Switching from the desktop app to Claude Code changes nothing while the contractor is on a consumer plan. For Claude Code to come under Legacy ZDR, it has to be used with API keys from a Commercial organization, one under Anthropic's Commercial Terms of Service.